A shell or CI job that exports an Amazon Bedrock API key for other work can block Terraform from managing Claude Managed Agents on Amazon Bedrock. That service takes no Bedrock API key; the Anthropic provider authenticates there by signing requests with AWS credentials from the account in `aws_account_id`. With `platform = "bedrock"`, the provider halts if the key's variable is set, so clear `AWS_BEARER_TOKEN_BEDROCK` before the run.

```bash
unset AWS_BEARER_TOKEN_BEDROCK
```